**My worker thread raised four minutes in. All I have is an exception and an id. How do I report that, versus a success?**

For async tools on the Claude Messages API, both outcomes are a second `tool_result` with the `tool_use_id` of the call you first answered as `"running"`. In Anthropic's Python loop, success carries the output as `content` and has no `status` field. A future whose `exception()` is set gets `"status": "failed"`.

```python
package = packages.pop(tool_use_id)
error = future.exception()
if error is None:
    result = {"type": "tool_result", "tool_use_id": tool_use_id, "content": future.result()}
else:
    result = {"type": "tool_result", "tool_use_id": tool_use_id,
              "content": f"{package}: {type(error).__name__}: {error}", "status": "failed"}
```

`packages` is a second dict, keyed by `tool_use` id and filled when the work starts. It records what identifies each running call's work, so failed or stopped results can name it.